A principal investigator between meetings asks Claude for the results of a quality check on her lab's single-cell data. She wants to look at the plots right away. The single-cell-rna-qc skill in Anthropic's Bio-Research plugin gives Claude an instruction for this handoff: when copying outputs for user access, copy individual files, not the entire directory. The stated reason is that users can then preview the files directly. The skill's `qc_analysis.py` script saves everything to `<input_basename>_qc_results/` by default. Under the instruction, Claude does not copy that folder as a whole. It copies the files themselves, such as `qc_metrics_before_filtering.png`, `qc_filtering_thresholds.png` and `qc_metrics_after_filtering.png`, so that the investigator can preview each plot.